**Why a call count from traces can come up short**

A team behind a grant-research assistant built a home-made counter: it tallies the bars in each trace and reports the total as the number of tool calls. The assistant uses Claude Managed Agents with async tools, a setup covered by the beta header `managed-agents-2026-04-01`. A developer asks whether the tally is certain to include every call.

It is not. The bars are OpenTelemetry spans, each a timed unit of work. Async tools support them, with gaps: a call that has no event also has no OpenTelemetry span, and a script has none either. Any call without an event is invisible to a counter that reads only spans. The team can keep the counter if they label it as a count of calls with spans. When a call seems to be missing from a trace, the first check is whether that call had an event.